Delegation, Description, Discernment and Diligence are the four parts of the 4D framework that Claude Academy teaches through its AI Fluency courses. A learner who wants the framework itself, as a way of working with AI that is effective, efficient, ethical and safe, can spend 4 hours on 14 lessons and 1 quiz. The course that offers this is called "AI Fluency: Framework and foundations".